**I maintain a Claude Code marketplace, and one plugin has `version` set in both its manifest and its marketplace entry. Which one wins?**

The manifest wins. For a marketplace added by source, Claude Code chooses its versioning rule from the `source` type of the plugin's marketplace entry. Every source type except `command` follows this order:

1. The `version` field in the plugin's manifest
2. The `version` field in the plugin's marketplace entry
3. A value derived from the source type, such as a shortened commit SHA, when neither field is set

So the entry's `version` only takes effect when the manifest has none. Plugins with a `command` source are the exception: their version always derives from what the command produced, and the entry's `version` is ignored.